**`dataControls.retrieve` and `dataControls.update` for Google provider projects (Anthropic TypeScript SDK, beta)**

`client.beta.organization.providers.google.projects.dataControls` is a beta resource of the Anthropic TypeScript SDK with two methods. `retrieve` reads the data controls of a Google provider project with a GET request, and `update` changes them with a POST request to the same path, `/v1/organizations/providers/google/projects/{project_number}/data_controls`. Each method takes the project number first, followed by an object of request parameters, and each returns `BetaGoogleManagedProjectDataControls`.

```ts
// GET
client.beta.organization.providers.google.projects.dataControls.retrieve(projectNumber, { ...params })
// POST
client.beta.organization.providers.google.projects.dataControls.update(projectNumber, { ...params })
```